User profile attribution on the Claude API means sending an end customer's `uprof_` ID on every request you make for that customer. A user profile is the record for one end customer. With its ID present, Anthropic can tell that customer's traffic apart from your own usage and from traffic belonging to your other end customers. The result is that a safety enforcement action, such as a restriction or a ban, can apply to one profile instead of your whole organization.